DoorDash has reached a point, co-founder Andy Fang said, where a lot of its best teams have designers and product managers embedded directly in the software development cycle. He added that they are all using Claude "to basically empower themselves." Fang made the observation in an Office Hours conversation with Boris Cherny, creator of Claude Code at Anthropic, after describing goals for designers to ship code to production.